**Retention periods compared: batches, programmatic tool calling and files**

*I keep mixing up the numbers. Which Claude API feature is 29 days, which is 30, and which has no fixed number?*

- **29 days:** batch processing (`/v1/messages/batches`), which requires async storage.
- **Up to 30 days:** programmatic tool calling (`/v1/messages` with the `code_execution` tool), which is built on code execution containers.
- **No single period:** the Files API (`/v1/files`), where a file stays until it is explicitly deleted or reaches its configured expiration.

All three features keep data, and none is eligible for HIPAA readiness or for zero data retention (ZDR), in either the Legacy form or the beta Enterprise Frontier Safeguards form. Under a ZDR arrangement, data that they handle falls outside the arrangement and follows these retention rules.